Linked billing on the Claude Platform, which lets customers of third-party platforms pay for Claude API usage without sharing an API key, launched in beta on November 17, 2026. Platforms supporting it at launch included Asana, ClickHouse, Factory, Gumloop, Harness, Higgsfield AI, Kilo Code, Linear, Major, Mintlify, Omni, OpenArt, Niteshift, Railway, Ramp, Runlayer, Tessera, Tines and Warp.